Enterprise Grid channel sharing lets other Slack workspaces influence how Claude Tag works in a channel, in two ways. First, Claude can be on because it is turned on for the same channel under another workspace. Second, sharing the channel with another workspace changes which Claude Tag Bundles apply there; a Bundle is a named set of access such as connectors and repositories. Both effects matter when auditing through the Claude Tag API, a beta feature for Claude Enterprise organizations only.